Mira builds a helpdesk chat window on the TypeScript Claude Agent SDK. Her users often type a short question and then paste a long error log, and she has been gluing the two together with a row of dashes. Version 0.3.277 of the SDK gave her a dedicated place for the log: it added `pasted_content` to `SDKUserMessage`, the SDK's user message type. The field holds text that the user pasted rather than typed, and that text is appended after the typed prompt.

Her window also shows a menu of slash commands, where she wants to mark the ones that ship with Claude Code. The same version added an optional `builtin` field to `SlashCommand`, which is set when a command is built into Claude Code. She can group the menu by that field and drop her hand-kept list of names.